Credentials in Linked billing (beta, Claude API) that can charge a customer come in two kinds. One is the app's operator service account, a non-human account in the developer's Claude organization and the only account that can bill linked customers. The other is a customer's own OAuth access token. Such a token counts as the operator service account, with a narrower reach: a request sent with it can bill the customer that the token belongs to and nobody else.